**Q: How do I see what my app looks like while I'm building it with the Exotool plugin for Claude? Is there some way to check progress as it changes?**

There is a live preview, and every save updates it. Exotool is a plugin in the Claude plugin marketplace for building Progressive Web Apps (PWAs) by describing them. As you work, Claude designs the screens, the logic and the stored data in your Exotool account, and Exotool compiles them into device-side and server-side code. The listing puts the preview behavior in these words: "every save updates a live preview." So after a change to the app is saved, the preview is where you look to see its current state.